# Decision Guide: Which Safeguards Does a Plugin Settings File Need?

Claude Code plugins can keep settings in `.claude/plugin-name.local.md`, with values in YAML frontmatter, the block between `---` markers. The plugin-settings skill of the plugin-dev plugin (anthropics/claude-plugins-official) recommends several safeguards. Some depend on what the plugin does, and some apply to every settings file.

**Does the plugin write user input into the file?** If so, sanitize it. The skill escapes double quotes in the input before placing it in a quoted line such as `user_setting: "$SAFE_VALUE"`:

```bash
SAFE_VALUE=$(echo "$USER_INPUT" | sed 's/"/\\"/g')
```

**Do the settings contain file paths?** Then check them for path traversal. The skill's example reads `data_file` into `FILE_PATH` and refuses any value containing `..`:

```bash
if [[ "$FILE_PATH" == *".."* ]]; then
  echo "⚠️  Invalid path in settings (path traversal)" >&2
  exit 2
fi
```

**Does the plugin read values that have a valid range?** Validate them. In the skill's example, `max_value` must match `^[0-9]+$` and lie between 1 and 100. A failing value produces a warning on stderr and is replaced by a default of 10. The two examples end differently: the invalid number falls back to a default and the script continues, while the invalid path stops the script with `exit 2`.

**What applies in every case?** Settings files should be readable by the user only (`chmod 600`), not committed to git, and not shared between users. The skill also says always to add the following to `.gitignore` and to document it in the plugin's README:

```gitignore
.claude/*.local.md
.claude/*.local.json
```